Staring at five provider tiles in the Claude Console, the developer of a wine-cellar inventory describer finds none that matches her company's identity system, a standards-compliant OpenID Connect (OIDC) provider. She starts to conclude that her service is stuck with a stored API key.

It is not. She is in the **Connect workload** wizard for Workload Identity Federation, which lets a workload exchange its provider's JWT for a short-lived Anthropic token. For any standards-compliant provider without its own tile, Okta and SPIFFE among them, the choice is **Custom OIDC**.

The five named tiles cover GitHub Actions, AWS, Google Cloud, Microsoft Entra ID and Kubernetes. Picking one of them prefills the issuer URL pattern and the match fields that the provider's JWTs support. A teammate whose job runs on GitHub Actions would select that tile and start from those prefilled values.